A genealogy app for the Mac is already registered in the Claude Console for keyless access to Claude. Its developer opens Xcode and asks what is left to change in the project.

App Attest needs two things on the app side. The first is in Xcode: add the **App Attest** capability to the app target under **Signing & Capabilities**. The second is in Swift: pass the client ID of the app integration (the app's registration in the Console) to `.appAttest(clientID:)` in the Claude for Foundation Models package.

```swift
.appAttest(clientID: "clid_...")
```

The client ID starts with `clid_` and is copied from the integration's **Overview** tab in the Claude Console. The package is in beta and requires the OS 27 betas, and its APIs might change. Testing needs a physical device with a Secure Enclave, since the Simulator cannot perform App Attest.